A firewall rule that trusts a fixed set of sender addresses can't be counted on to recognize span deliveries from Claude Platform on AWS, since the addresses they originate from may differ over time. The recommended check is a credential carried in a request header, such as an authorization header configured on the OpenTelemetry destination. This is the source-address rule for OpenTelemetry export on Claude Platform on AWS.